A developer at a procurement startup needs Claude to profile several suppliers in one request. Unsure whether one sample is enough, she has been pasting a separate copy of the template for every supplier.

A single example format in a prompt can govern several items. Anthropic's market intelligence example contains just one sample `<competitor>` block, written for a placeholder company called "Rival Inc". The prompt ends with "Now, analyze AcmeGiant and AcmeDataCo using this format." The example reply from Claude holds two `<competitor>` blocks, one per company, with identical structure.

The supplier prompt can follow that model:

```text
Output following this example format:

<supplier>
  <name>Placeholder Co</name>
  <overview>A 50-word summary.</overview>
  <risks>- Bullet points</risks>
</supplier>

Now, analyze Supplier A and Supplier B using this format.
```

The placeholder name shows where each real supplier's name belongs.